Fans ask a concert venue's Claude-based chatbot about doors, seating and bag rules. Months ago, while setting up the eval in build-eval (the step that creates the test suite and picks its display columns), the developer chose to show only accuracy. Now the venue wants cheaper answers one quarter and faster answers the next.

Both aims are valid goals for the `/claude-api hillclimb` workflow, which iterates on an app against a fixed eval, and each one forces a column. The loop's state file, `_state.json`, lists performance measurements under `perf_fields`. A cost goal requires `cost_usd` there, and a latency goal requires `latency_s`. This holds whether or not the field was picked as a display column in build-eval.

So before the cost climb, the developer checks that `cost_usd` is in `perf_fields`, and does the same for `latency_s` before the latency climb.